# Style rules for scripts and their instructions in an Agent Skill

These rules govern how an Agent Skill, a folder of instructions and resources headed by `SKILL.md`, presents its utility scripts to Claude.

**Rule 1: Ship deterministic logic as a file.** When an operation has a fixed procedure, write the script yourself. A bundled `validate_form.py` replaces a request for Claude to generate validation code. Pre-made scripts are more reliable than generated code and behave consistently across uses.

**Rule 2: Choose the verb deliberately.** Every mention of a script should say whether Claude executes it or studies it.

- Execute: "Run `analyze_form.py` to extract fields"
- Read as reference: "See `analyze_form.py` for the extraction algorithm"

Execution is the preferred choice for most utility scripts.

**Rule 3: Give the whole command.** Pair a one-line purpose with the exact invocation, as an example PDF form Skill does:

````markdown
**fill_form.py**: Apply field values to PDF

```bash
python scripts/fill_form.py input.pdf fields.json output.pdf
```
````

**Rule 4: Make paths and names easy to follow.** The command above uses `scripts/fill_form.py` with a forward slash; backslashes are to be avoided. Names should reveal content, so prefer `form_validation_rules.md` to `doc2.md`. Directories should follow domain or feature, as `reference/finance.md` and `reference/sales.md` do and `docs/file1.md` and `docs/file2.md` do not.

**Rule 5: Write validation errors that lead to a fix.** Be verbose and specific. State what was not found, then list what exists: "Field 'signature_date' not found. Available fields: customer_name, order_total, signature_date_signed". A message of this kind helps Claude correct the issue.